# Troubleshooting: a Claude Code background session that hangs or dies

A background session is a Claude Code session that runs in the background instead of in the foreground of your terminal. Four messages concern restarting one.

**Symptom:** `terminal host process died — press Enter to restart`, or `This session's terminal host process died`.
**Meaning:** The terminal host process that belongs to this background session is no longer alive.
**Action:** The first wording names the recovery. Press Enter and the session restarts.

**Symptom:** `Session isn't responding`, or `Press enter again to restart this session — it isn't responding`.
**Meaning:** The background session has stopped answering.
**Action:** Press Enter a second time, which restarts the session.

**Symptom:** `Can't /restart here. Exit and run claude respawn --all`.
**Meaning:** The `/restart` command is unavailable where you typed it.
**Action:** Leave Claude Code first, then run this from the shell:

```bash
claude respawn --all
```

**Symptom:** `This session restarted <time> after its next /loop wakeup was due, so that wakeup will not fire`.
**Meaning:** The session came back later than the moment when its next `/loop` wakeup should have happened. The `<time>` placeholder tells you how late the restart was.
**Action:** Treat that wakeup as lost, because Claude Code does not fire it after the restart.

The last entry matters whenever a session that uses `/loop` has been down. A restart brings the background session back, but a wakeup whose due time passed before the restart stays missed, so look for this message before assuming that the looped work ran.